# Questions a board might ask about Claude for Nonprofits

**What is it, and when did it begin?**
Claude for Nonprofits is Anthropic's offering for nonprofit organizations. It launched in December 2025 with discounts of up to 75%, a free AI Fluency course built with GivingTuesday, and connectors for Blackbaud, Candid, and Benevity. On October 26, 2026, Anthropic added a plugin of skills and connectors.

**Why does Anthropic offer it?**
Anthropic is a public benefit corporation, and it says this gives it a responsibility to make sure its products are accessible and useful to organizations working on the world's hardest problems.

**Who controls access?**
Anthropic says an organization's admins manage who has access and which connectors the organization can use.

**Is our data used for training?**
By default, according to Anthropic, its models are not trained on the organization's data. The Anthropic Trust Center holds the security and compliance documentation for IT teams.

**Who can help us adopt Claude?**
On October 26, 2026, Anthropic listed a growing group of partners able to support nonprofit adoption. They included Vera Solutions, v4c.ai, Slalom, SapienAI, Myridius, Idealist Consulting, fusionSpan, Deloitte, Civis Analytics, The Bridgespan Group, Boston Consulting Group (BCG), and Accenture.

**Is the plugin a one-time release?**
Anthropic called it the first of several releases that it would keep building with nonprofit organizations, and it invited organizations to say what would help their teams most.